Migrating an older HTTP integration with the Claude API to Bearer authentication involves removing a header as well as adding one, because a request should present its Developer API key in only one header. The one to drop is the legacy `x-api-key`, which is still accepted if you prefer to keep it alone. The one to add is `Authorization`, with the key written after `Bearer`.